**An output cap that used to be enough**

A report that took 10,000 tokens on Claude Sonnet 4.6, Claude Sonnet 4.5, Claude Sonnet 4 or Claude Haiku 4.5 would take roughly 13,000 on Claude Sonnet 5.6, although the exact increase depends on the content. The newer tokenizer yields about 30 percent more tokens for identical text. Cost forecasts should be redone with that in mind, and so should the request's output cap: `max_tokens`, written `MaxTokens` in the C# and Go SDKs and `maxTokens` in the Java and PHP SDKs.